`strictKnownMarketplaces` and `blockedMarketplaces`, the plugin marketplace allowlist and blocklist, have a different reach depending on where they're set. In a settings file on a computer, they apply to Claude Code on that computer and not to claude.ai. For a Claude Team or Enterprise organization to have marketplaces checked in claude.ai, an Owner adds the keys under **Managed settings** at **Organization settings > Claude Code**.